Interactive viewers in a shared Claude Science chat let teammates explore figures, tables, protein structures, and other results. They work for people in the same Team or Enterprise organization who open the shared chat on a computer. Those teammates don't have to add the **Claude Science** plugin themselves, provided the organization makes it available to them. The viewers also require **Artifacts** to be on in **Organization settings > Artifacts**.